**Claude in Chrome and Meeting Preparation**

Claude in Chrome is an extension for the Chrome browser that lets Claude work directly with web pages on a person's behalf. Claude can read a page's content, click, type, and navigate from one site to another.

Preparing for a day of meetings suits these abilities because the information is split between a calendar and an inbox. With Claude in Chrome, Claude can open Google Calendar, look at the attendee list of each meeting, and move over to Gmail to search for relevant threads with those people. It can also book conference rooms. The cross-referencing of attendees, threads and meeting details is handled by Claude.

The task has a required setup. Google Calendar must be open and showing tomorrow's date, Gmail must be open in another tab, and the user must be logged into both. Claude travels between the two tabs as it gathers context for each meeting.

When asked to get the user ready for tomorrow, Claude reviews every meeting and produces a prep summary organized by what needs attention. A summary can sort the day into three groups:

- **Needs prep:** external meetings, each with context such as a recent email thread or an unopened slide deck.
- **Missing logistics:** meetings without a room or a video link, each paired with a suggested fix.
- **Ready to go:** meetings that need no action.

In one example day of seven meetings, the summary ended with a short numbered list of things to do and an offer to book the rooms and add the missing link.